A tutor bought Claude Pro through Google Play, then upgraded in place to the Claude Team plan when he started a small tutoring business with partners. Three days later no refund has arrived, and he wonders whether the old subscription is still running.

For Pro, Max, or Ultra subscriptions purchased through Google Play, Anthropic asks Google Play to cancel the subscription and refund the unused time. These refunds usually take one to two weeks, so three days without one is within the normal range. The roughly 24-hour refund timing applies to subscriptions bought directly from Anthropic.

He does have one thing to do himself: check Google Play. If the personal plan still shows as active, he should cancel it there.